A controller at a metal stamping plant wants job costs out of the company's ERP and is ready to pay a contractor to write integration code this week. The custom-connector skill in Anthropic's Claude for Manufacturing plugin would have Claude slow that down. Step 3 of its workflow tells Claude to work an access ladder in a fixed order: vendor MCP, community MCP, documented API, database access, Zapier, and finally export. The rule is stated directly: "Do not build before checking what already exists." The skill's reason is that most of the time something does, and a vendor has often shipped an MCP server without announcing it anywhere the customer would see. So for the controller, the first question is whether the ERP vendor already offers one. Claude reads the details of each rung in `reference/access-ladder.md`.